**Worked example: a credentials file rollout to Claude Desktop on 3P**

An administrator connects Claude Desktop on 3P (19.9903.0 or later) to Claude Models on Google Cloud (Anthropic managed), which is the Claude API operated by Anthropic and billed through Google Cloud. She picks the credentials file method, in which a Google credentials file is distributed to devices. Three users report problems.

She asks each of them for the precise wording. Anyone whose message failed can click **View details** on the error, which displays Google's response. Errors from **Test connection** or from signing in count as evidence too, and she matches each one to its check.

**First user.** His error names the credentials file. The thing to confirm is that the file exists at that path on his device, so she looks there and finds that it was never delivered.

**Second user.** Her error reads `invalid_client`. Because this deployment uses a credentials file, the administrator inspects whether the file holds valid Google credentials. Had the deployment used in-app Google sign-in, where users sign in through a browser with an OAuth client, the same error would have meant verifying the OAuth client ID instead.

**Third user.** Weeks later he gets HTTP 401. The administrator checks whether the credential that the file holds, or points to, is still valid. The same question applies when the error reports missing or expired credentials. On a team that used gcloud sign-in, she would have checked that the user's sign-in was current, and with a helper script, which is an organization's own tooling for getting Google access tokens, that the script prints a current token.